**CLAUDE.md as the home for persistent agent rules**

CLAUDE.md is the place for rules that a Claude Agent SDK agent must follow throughout a session. The SDK loads it through `settingSources`, and its content is re-injected on every request. The initial prompt has no such guarantee. Compaction, the SDK's automatic summarizing of long conversations, replaces older messages with a summary, so a specific instruction given early in the conversation may not be preserved. Text in CLAUDE.md remains present after compaction because it is sent again each time.